To make an environment variable apply to every Claude Code session, or to distribute it to a whole team, put it in a settings file. Variables defined there also reach the subprocesses that Claude Code launches. The place for them is the `env` key, an object whose entries pair a variable name with a string value. User, project, local and managed settings all accept the key, although certain variables are off limits to project and local settings.